**Both cache counts show 0 early in a conversation**

A Messages API response may report 0 for `cache_read_input_tokens` (tokens read from the cache) and 0 for `cache_creation_input_tokens` (tokens written to it) even though the request included `cache_control`. At the start of a chat, this can simply mean the request is too short to be cached. On Claude Opus 5.5, both counts stay at 0 until the request, system prompt included, reaches at least 512 tokens, which is that model's minimum length for prompt caching.